Working Group Leads and Interest Group Facilitators, the people who head Model Context Protocol (MCP) groups, share four personal requirements under SEP-2149. Each must hold at least Member status on the MCP Contributor Ladder, which defines the org-wide contributor roles. Each must have demonstrated sustained engagement with the group's scope area, be able to facilitate across organizational boundaries, and commit to running the group's operations. SEP-2149 is a Specification Enhancement Proposal created on 2025-01-15. It is Final, so later changes do not appear in it.